**When a second working copy just doesn't work**

Marek builds firmware with an old toolchain that has the project's folder path hard-coded in dozens of scripts. A second copy of the repository in another directory won't compile. His Claude Code background jobs are blocked from editing the main folder until they move into a separate copy, which is useless to him.

That block comes from `worktree.bgIsolation`, whose default value `"worktree"` stops `Edit` and `Write` under the session's current directory in the main checkout until the session calls the `EnterWorktree` tool. For a repository where git worktrees are impractical, Claude Code offers `"none"`:

```json
{
  "worktree": {
    "bgIsolation": "none"
  }
}
```

Background jobs then edit the working copy directly, the same files Marek has open. The key is accepted in user, project, local, and managed settings, so he can put it in this repository's `.claude/settings.json`.